An HR partner at a bookstore chain is picking employees to help colleagues adopt new tools, and her shortlist contains only enthusiasts from head office. Anthropic's Enterprise AI Transformation Guide for Retail suggests a wider net. It advises identifying and empowering AI change champions at every organizational level. The mix should include respected managers who influence their peers, technical experts who understand both legacy systems and AI capabilities, early adopters enthusiastic about innovation, and skeptics "whose questions reveal legitimate implementation concerns." So the doubters she left off belong on the list. The guide also says what champions should receive: additional training, direct access to leadership, and recognition that raises their status and makes their advocacy visible across the organization.